**If verification passes, does that mean every Anthropic access was logged correctly?**

*My understanding is that a clean run against the Access Transparency transparency log shows we have a complete, accurate picture.*

That reads too much into it. The log (beta, served by the Claude Compliance API) demonstrates one thing: whatever Anthropic committed to it has stayed unchanged since. It offers no proof that each access was recorded in the first place, nor that a recorded event describes its access accurately.

The log also leaves Access Transparency itself as it was. The scope of what the feature covers is the same with the log, and so is the time at which events arrive.